**Q: If I ask the Operations plugin's risk-assessment skill for a list of risks, what gets recorded about each one?**

The skill, from Anthropic's anthropics/knowledge-work-plugins repository, calls that list a risk register, and its format documents seven fields for each risk:

- **Description:** what could happen.
- **Likelihood:** High, Medium or Low.
- **Impact:** High, Medium or Low.
- **Risk Level:** Critical, High, Medium or Low.
- **Mitigation:** what is being done to reduce likelihood or impact.
- **Owner:** who is responsible for managing the risk.
- **Status:** Open, Mitigated, Accepted or Closed.

Likelihood and Impact each have three possible values, while Risk Level has four, because the skill's matrix rates high likelihood combined with high impact as Critical.